**Do plugins we add next month pick up the marketplace default?**

*I assumed a marketplace default only touches the plugins that exist when you set it, so I planned to rerun my script after every new plugin. Is that needed?*

No, you don't have to rerun it. After you set a default with the Plugins API's Update Plugin Marketplace endpoint (`POST /v1/organizations/plugin_marketplaces/{marketplace_id}`), each Plugin in that marketplace that lacks its own setting takes the default as its organization-wide installation setting. That covers Plugins added to the marketplace afterward as well as the ones already there. The default applies only to Plugins without a setting of their own. This works in Claude Enterprise organizations without HIPAA readiness enabled, on marketplaces the organization itself owns.